`CallWithBearerToken` appears under two IAM prefixes on Amazon Bedrock, one per endpoint, and a policy that blocks long-term bearer tokens (Amazon Bedrock API keys used to call Claude without request signing) has to deny both. `bedrock-mantle:CallWithBearerToken` goes with the condition key `bedrock-mantle:bearerTokenType` and covers the `bedrock-mantle` endpoint. `bedrock:CallWithBearerToken` goes with `bedrock:bearerTokenType` and covers `bedrock-runtime`. Each pair gets its own Deny statement. One statement alone isn't enough, because the same token is accepted on both endpoints.